When an alarm fires at the payments company where Dmitri is on call, he wants Claude Code to start working at that moment, called by the monitoring system and not by a clock.

An API routine does this. It is a Claude Code routine, an automation configured once with a prompt, repo and connectors, that is triggered by API calls. Anthropic released routines in research preview on April 14, 2026. Every routine gets its own endpoint and auth token; POSTing a message to it returns a session URL. Claude Code can therefore be wired into alerting, deploy hooks, internal tools or anywhere else an HTTP request can be made. Dmitri would point his alerting at the endpoint and use a prompt like Anthropic's example:

```
Read the alert payload, find the owning service, and post a triage summary to #oncall with a proposed first step.
```